A coding bootcamp instructor is preparing a lesson on getting good-looking interfaces out of Claude Opus 4.6. She has already handed out Anthropic's sample `<frontend_aesthetics>` system prompt, a short block of design guidance, and students want something longer to read and something fuller to study.

Anthropic offers two resources that go further:

- **A blog post** on improving frontend design through skills, which serves as the detailed guide: https://www.claude.com/blog/improving-frontend-design-through-skills
- **The full skill definition** for frontend design, kept in the `anthropics/claude-code` repository on GitHub at this path:

```text
plugins/frontend-design/skills/frontend-design/SKILL.md
```

The direct link is https://github.com/anthropics/claude-code/blob/main/plugins/frontend-design/skills/frontend-design/SKILL.md. She assigns the blog post as reading before class and opens the skill definition on the projector, so that students can compare it with the snippet they already have.